/author-country-plugin is a command in the Arfiti plugin for Claude that helps a user design their own country plugin. That plugin can be a payroll calculator or a VAT declaration. According to the Claude marketplace listing, it works with the user's Arfiti company through the same connector, the Arfiti connector that connects to mcp.arfiti.com.